# Decision guide: considering Claude Mythos 5.2 in AWS GovCloud (US)

These four questions are for U.S. public sector IT leaders weighing Claude Mythos 5.2, which Anthropic announced for verified teams in AWS GovCloud (US) on November 30, 2026.

**1. Is your code checked one service at a time?**
If so, serious vulnerabilities may be hidden, including those that stem from how systems connect and work together. Weaknesses that each appear minor can be joined into an exploit chain, a linked series of flaws that lets attackers reach sensitive information, take control of systems or disrupt key services.

**2. Can your team absorb more findings?**
Anthropic argues that validation, the work of verifying findings, is the new bottleneck, because that work grows with the volume of findings. IT leaders who speed up vulnerability discovery should, in Anthropic's view, plan to increase validation and remediation capacity.

**3. Who will submit the application?**
Access runs through Anthropic's Cyber Verification Program (CVP). The people who can apply are account owners and admins, acting to give their security teams access.

**4. Does your plan depend on approval?**
Approval is uncertain. Anthropic limits Mythos 5.2 in AWS GovCloud (US) to organizations verified through CVP, sets additional eligibility requirements, and warns that not every applicant will qualify. The restriction is meant to keep advanced capabilities in the hands of defenders.